Claude for PowerPoint may not appear for users after an admin deploys it if the organization has disabled the Microsoft 365 Admin Center setting "Let users access the Office Store". The workaround is to deploy the add-in with its custom manifest XML file. An IT administrator downloads that file from https://pivot.claude.ai/manifest-powerpoint.xml, saves it to a secure location, and then uploads it in the Admin Center.